Inference hooks, the Claude Enterprise beta feature that Anthropic announced on August 5, 2026, runs its prompt check before the model starts generating. Claude sends the prompt, along with its surrounding context, to the organization's security server. The server answers with a verdict, which is either allow or deny. Claude proceeds only once it has that verdict.